Improving Claude as a PR reviewer and keeping minor findings from piling up both take regular attention. Ratings on findings drive the improvement. A limit written into the `REVIEW.md` policy file holds down the number of Nit-level findings, for example by reporting at most five and summarizing the rest as a count. Checks that CI already enforces and generated paths are left out. The tech lead carries out this tuning once a month.